Hye-jin is building an internal catalog that lists her company's packaged agent instructions. She wants each entry to show an owning team and a review tier, but no standard field covers either, so she has been tracking them in a separate spreadsheet that drifts out of date.

The Agent Skills format offers the optional `metadata` field in `SKILL.md` frontmatter. It is a map from string keys to string values, and clients can use it to store additional properties that the Agent Skills spec does not define. Her catalog can keep its properties there:

```yaml
metadata:
  northwind-owner: payments-team
  northwind-tier: "2"
```

Both keys and values are strings. Hye-jin prefixes the keys with her company's name because key names should be reasonably unique, which avoids accidental conflicts with properties that others might store in the same map.